`client.Messages.Batches.List` lists message batches in the Anthropic Go SDK. After the `context.Context`, its only argument is an `anthropic.MessageBatchListParams` value, so no batch ID is passed. The call sends GET /v1/messages/batches. What it returns is a paginated result of type `*pagination.Page[anthropic.MessageBatch]`, along with an `error`.

```go
// Signature
client.Messages.Batches.List(ctx context.Context, params anthropic.MessageBatchListParams) (*pagination.Page[anthropic.MessageBatch], error)
```